A companion text report accompanies `report.html` at the close of an eval hill-climb on a Claude-powered app. It is short, and it goes in the PR description when the user wants a pull request, or in a markdown file otherwise. It does not replace `report.html`. For transcripts (full viewer), trace files (lite version) and other per-case detail, the text report points to `report.html` and avoids copying that material inline.